The question being asked decides which Claude reporting API fits. If the question is how many tokens a Claude organization consumed and what they cost, the answer comes from the Usage and Cost Analytics API. If it concerns Claude Code use, or the way people in a Claude Enterprise organization work with Claude, the Analytics APIs supply the report.